On each trace delivery to an OpenTelemetry collector, the Claude API appends `/v1/traces` to the registered base URL, unless a full traces URL has been given in `traces.endpoint_url`. For that reason the per-signal path should be left off when registering the collector. A prefix before it, `/otlp` for instance, is fine to include. The base URL in question is the `endpoint_url` parameter of the beta telemetry destination resource.